**If I hand over the Account Transactions report from Xero, Claude can count my unreconciled bank lines from it, can't it?**

It can't, because unreconciled lines do not appear in that report. Unreconciled bank lines are money that moved but has not been matched to a bill, invoice, or spend/receive transaction. In the export fallback of the month-end-prep skill (Anthropic's Small Business plugin), used when Xero is not connected or not authorised, the Account Transactions report serves as the register alongside the Profit and Loss export. The skill gives Claude two ways to handle the gap: ask you for the unreconciled count from the bank reconciliation screen as a third item, or state in the close packet that the count was not available.